Agent field names in Claude Managed Agents (beta) vary by SDK language. The C# and Go SDKs capitalize them: `Name`, `Model`, `System`, `Tools`, `Skills`, `Multiagent`, `Description` and `Metadata`. The Ruby SDK writes the `system` field as `system_`. For `mcp_servers`, Java and PHP use `mcpServers`, C# uses `McpServers`, and Go uses `MCPServers`.